**Existing Anthropic agreements and Claude Desktop on 3P**

A customer's existing commercial agreement with Anthropic continues to apply to its use of the Claude Desktop application in third-party (3P) mode, the mode in which inference runs through a provider that the customer configures. There is one exception: the customer and Anthropic can mutually agree otherwise. Inference usage is a separate matter, billed by the configured provider.